**Which ADITUS Evo tools deal with getting rid of exhibitor recommendations?**

Two tools in the ADITUS Evo connector's Claude marketplace listing handle this, and both work by ID:

```
delete_exhibitor_recommendations_by_id
delete_exhibitor_recommendation_matching_configurations_by_id
```

The first deletes an exhibitor recommendation itself. The second deletes a matching configuration for exhibitor recommendations. Both are separate from `delete_exhibitors_by_id` and `delete_exhibitors_bulk`, which target exhibitors rather than recommendations. ADITUS Evo is an MCP (Model Context Protocol) connector that links AI assistants such as Claude with the ADITUS Evo event platform, and these tools are part of the set it offers to the assistant.